# How memory works inside Claude projects

A project in the Claude apps is a workspace that groups chats together with uploaded knowledge and instructions. Memory is a separate feature, and projects have their own rules for it.

**Availability.** On the Free, Pro, Max, and Ultra plans, memory starts out switched on in Claude on the web, Claude Desktop, and Claude Mobile. Team and Enterprise plans work differently: there, owners control whether memory is available.

**What a project chat draws on.** Every project keeps a memory of its own. In a chat inside a project, Claude uses two sources together: that project's memory and the user's memory from chats outside of projects. Memory from other projects is not used. Someone with a "Garden plans" project and a "Spanish lessons" project can therefore expect the garden chats to use garden memory plus memory from standalone chats, and nothing from the Spanish project's memory.

**Where new memory goes.** Memory that forms during project work is saved to the project. It does not necessarily stay there, however. For a user who has memory turned on, Claude can also reference it in chats outside of projects.

**How to separate a project.** The setting "Use account memory" governs the link between a project and chats outside of projects. It appears under **Memory** on the project's page. Turning it off keeps that project's memory fully separate, which overrides the sharing described above: the project's memory and the memory from chats outside of projects no longer mix.